**`unSubscribe(nullptr)` and `RemoteVideoHandler` in the Zoom Video SDK wrapper**

`unSubscribe(nullptr)` at line 987 and the `RemoteVideoHandler` allocation at line 947 are two medium-severity handler issues that the Zoom plugin's "UI Integration Guide for Zoom Video SDK Windows" finds in the C++/CLI wrapper. The first call should receive the actual delegate that was used for the subscription, not a null pointer. The second is a memory leak, and the review's fix is to store the handler and delete it in `UnsubscribeFromUserVideo`.

```cpp
videoPipe->unSubscribe(handler);  // Pass actual handler
delete handler;
```